**New here. Will Claude remember what I said in an Anthropic Interviewer survey the next time we chat?**

That depends on whether you have Memory turned on and on what you chose during the interview. Anthropic Interviewer is a research survey tool on consumer products such as Claude Free, Pro, and Max. For sessions completed on or after September 29, 2026, a participant who has enabled Memory may have their interview responses added to their Memory, or used to personalize future conversations with Claude. Either use is consistent with the choices made during the session, so those in-session choices shape whether your answers carry over into later chats.